**Putting tool or prompt data into a prompt-based hook**

An LLM-driven Claude Code hook often needs the data it is judging, and it gets that by placing a variable such as `$TOOL_INPUT`, `$TOOL_RESULT` or `$USER_PROMPT` in its prompt text:

```json
{
  "type": "prompt",
  "prompt": "Evaluate if this tool use is appropriate: $TOOL_INPUT",
  "timeout": 30
}
```

Behind those variables are input fields that vary by event. PreToolUse and PostToolUse carry `tool_name`, `tool_input` and `tool_result`, UserPromptSubmit carries `user_prompt`, and Stop and SubagentStop carry `reason`. Anthropic's hook-development skill calls them event-specific fields.